The `research-agent` Docker image in Anthropic's claude-cookbooks repository is built with `claude_agent_sdk/` as its build context, which is the parent of `hosting/`. The reason is that the image needs `research_agent/` and `utils/` alongside `hosting/`. The build command is run from the parent directory and points to the Dockerfile with `-f`.

```bash
cd claude_agent_sdk/
docker build -f hosting/Dockerfile -t research-agent .
```